# One Question Through Contract Reasoning, Step by Step

This timeline follows a single question through Contract Reasoning, the contracts skill of Anthropic's experimental Claude for Healthcare plugin for Claude Code.

**Before the session.** An analyst copies a batch of agreements into `corpora/mycontracts`, a corpus folder inside the project directory. Files may be .pdf, .docx, .xlsx, .pptx, .txt, .md or .html. Claude Code is then launched from that project directory.

**The question.** The analyst types:

```
/contracts which of these have an evergreen renewal clause?
```

As this is the first use, the skill reads the contracts in.

**The plan.** The question becomes a research brief, and the analyst is shown how the skill interpreted it and what it will read. Work stops here until the analyst says to go. There is no other pause.

**The reading.** With confirmation given, the skill works silently. Every contract is read in parallel extraction passes that use no tools, and reader agents rescue anything those passes cannot finish. Each cited finding is filed in a local SQLite database.

**The answer.** The reply is composed from the stored findings and delivered in chat, opening with the judgment calls and continuing to the answer itself. The skill's README states that every claim carries a quote that was checked against the source document at the moment it was recorded.

**The follow-up.** Finally, the skill asks how the answer was. The analyst's feedback is de-identified and written to an observations log, which the analyst can choose to share with the plugin's maintainers.